**What settles whether hours were posted**

Two pieces of evidence can settle whether an operation's booked hours were posted or measured: the operation's labor tickets, or the backflush setting that the ERP holds for that work center. The `data-consolidate` skill in the Claude for Manufacturing plugin has its report point to these, because its backflush check shows only how the numbers look and the plant may know something different. For that reason the skill treats the resulting flag, `probable_standard`, as probable and not as proven.